A listener tells a playlist-building agent "nothing slower than the first track" while it is still searching the catalog. The app forwards those words in a `role: "system"` message after the search results, and on Claude Haiku 5.5 the request sometimes has no effect.

Claude Haiku 5.5 and Claude Sonnet 5.5 are trained to resist prompt injection through tool results, meaning instructions planted in tool output. They might treat a system message right after a tool result as untrusted text and ignore it. On these two models, the Claude Messages API request should carry the listener's words as a `text` block after the last `tool_result`, within the same `user` message:

```json
{
  "role": "user",
  "content": [
    { "type": "tool_result", "tool_use_id": "toolu_01", "content": "42 tracks found" },
    { "type": "text", "text": "Nothing slower than the first track." }
  ]
}
```

The system message route for relaying user input remains usable on the other supported models.